Being told to ask an organization owner, with no button to press, is what a member meets on a turned-off Security posture page in claude.ai when a custom role's **Security posture** row is that member's only source of access. The wording understates who can help. Besides Owners, a Primary owner qualifies, and so does a colleague whose custom role has **Owner access**. For all of them the disabled page displays a **Turn on** button.